**Q: Do I have to attach the tab-state block to every single browser tool result, or only some of them?**

Only some require it. With Claude's browser use tool (`browser_toolset_20260801`), your application reports open tabs in a `browser_state` content block. The four tab-management members, `new_tab`, `switch_tab`, `close_tab` and `list_tabs`, need it on every successful result. For any other member, such as `navigate` or `left_click`, it's optional.

Send it on those other results when something moved: a tab opened or closed, a different tab became active, a tab's title or URL changed, or you have `state_changes` (side effects such as opened tabs or downloads) to report. Whenever you do send it, `tabs` must list every open tab, not just the ones that changed.